**We're shutting down a deploy pipeline that gets its Anthropic credentials through a federation rule. If I archive that rule, does every token it handed out die on the spot?**

Not every token. Archiving a federation rule in the Claude API, with `POST /v1/organizations/federation_rules/{federation_rule_id}/archive`, stops token exchange through that rule immediately, so the pipeline can no longer trade its external OIDC identity for a new OAuth access token. Tokens the rule minted before the archive are a different matter: they remain valid until they expire. Expect the pipeline to keep working with any token it already holds until that token reaches its expiry.